A cache prefix in Claude prompt caching is the portion of a request that runs from its start up to a cache breakpoint. The Claude API assembles prefixes in a fixed order: `tools` first, then `system`, then `messages`. These three parts form a hierarchy in which each level builds on the ones before it, so a prefix that ends inside `messages` also includes the system prompt and the tool definitions.